**I'm about to build some automation on top of the Claude API's tunnel endpoints. I assume I'll get the usual warning period before anything changes, right?**

Don't count on one. The Tunnels API, whose endpoints sit under `/v1/tunnels`, is in research preview and may change without a deprecation period. Automation written against it could need updating with no transition time in which the old behavior keeps working.

There is also a header requirement to build in from the start. Requests to the Tunnels API must include this beta header:

```
anthropic-beta: mcp-tunnels-2026-06-22
```

Add it to every Tunnels API call your automation makes, for example when archiving a tunnel certificate.